**Write tools for personal Microsoft accounts**

Write tools in Claude's Microsoft 365 connector are the tools that take actions, such as sending an email, instead of only reading. For a personal Microsoft account (Outlook.com, Hotmail, Live, or MSN, connected on a Free, Pro, Max, or Ultra plan), they are available as soon as the account is connected, because no admin setting exists for them. Attribution, rate limits, and the attachment restriction still apply to these tools.